**A mentoring conversation about generating Office files with Claude**

Priya was adding a feature to a Python service that already called the Claude Messages API. Users would ask for a slide deck and get a file back.

"I started reading about `client.beta.agents`," she said. "Do I create an environment and a session first?"

Tomás shook his head. "That is Managed Agents, a different surface. On the Messages API you enable Agent Skills with the `container` parameter plus the code execution tool. Agents, sessions and environments play no part."

She asked what a skill contained. He explained that it packages task-specific instructions and files, which Claude loads when they are relevant, and that Anthropic pre-builds several, such as `pptx`, `xlsx`, `pdf` and `docx`. "For the list of what's available, call `GET /v1/skills`. That endpoint needs no beta header."

He typed the request for Claude Opus 5.6:

```python
response = client.messages.create(
    model="claude-opus-5-6", max_tokens=16000,
    container={"skills": [{"type": "anthropic", "skill_id": "pptx", "version": "latest"}]},
    tools=[{"type": "code_execution_20260521", "name": "code_execution"}],
    messages=[{"role": "user", "content": "Create a 3-slide presentation on X"}],
)
```

"So it's the plain `messages.create` method," Priya said.

"Yes, with no beta header on this call either."

Her last question was how the deck reached the user. Tomás said generated files such as `.pptx` or `.xlsx` are written inside the execution container, and the response includes a file ID for each one. Her service would hand that ID to the Files API with `client.files.download(file_id)`, or over HTTP with `GET /v1/files/{id}/content`.